Every evening Samuel leaves the Claude desktop app open on his screen because he worries that quitting it will cut off the coding work he handed to Claude Code. He would rather close everything when he leaves his desk.

The **Cloud** environment addresses this. Sessions started with it run in the cloud and continue even if the app is closed. In the app's **Code** tab, Samuel clicks the environment selector, which is the first control in the row under the prompt box, and selects **Cloud** instead of an entry in the **Local** group. He then types his task and can quit the app while the session carries on. The Code tab requires a Pro, Max, Ultra, Team, or Enterprise subscription.